# True or False: Four Claims About Claude and Non-English Languages

Each statement below concerns multilingual support, meaning Claude's handling of input and output in many languages.

**"Only the top Claude tier handles languages other than English."**
False. Multilingual support comes with every Claude model. Claude Haiku 5.5, Claude Sonnet 5.6, Claude Opus 5.6 and Claude Fable 5.2 all have it, and so do the other models. Performance does vary by language, so a developer should test the languages that matter to the use case.

**"A request has to opt in before Claude works in Arabic or Japanese."**
False. The capability is always on for the Messages API, and it is always on for Managed Agents too. Stating the target language in the system prompt is still recommended for production applications. That instruction makes the response language reliable across turns, which is a separate matter from enabling a feature.

**"All the AWS options list the same APIs for multilingual support."**
False. Three offerings are involved, and they fall into two groups. Amazon Bedrock and Amazon Bedrock (bedrock-runtime) each list the Messages API and nothing else. Claude Platform on AWS lists the Messages API along with Managed Agents. In every case the entry covers all models.

**"On Microsoft Foundry, any Claude model can do multilingual work through the Messages API."**
True. Foundry shows the status Available for all models through the Messages API. That API is the single one listed for multilingual support on Foundry; Managed Agents does not appear there.